**WeWeb (Claude marketplace plugin)**

WeWeb is a plugin listed in the Claude marketplace at claude.com/marketplace/plugins/weweb. Its tagline is "Build your WeWeb projects using Claude," and the page offers an "Add to Claude" link. According to the listing, WeWeb MCP lets users use all the features of WeWeb's no-code editor through Claude. The listing also names the plugin's tools, among them `createPage`, `createClass`, `createTableView` and `createAppWorkflow`.